Registry tokens should be kept in the token variables and out of files like `~/.bunfig.toml` and `~/.yarnrc.yml`, which Claude Code's sandboxed commands can still read since Bun and Yarn need them to start. The token variables for npm, Yarn, Corepack and Bun are hidden from those commands, as is `~/.npmrc`. Two failures follow inside the sandbox: installs requiring a private registry token, and Yarn 1.x whenever `~/.npmrc` exists, as it reads that file on each run. This is the behavior of the HIPAA settings example, `settings-hipaa.json` in the anthropics/claude-code repository.